**How to give Claude Code access to information outside the repository**

Some of what Claude needs sits in another system, such as an issue tracker or an error dashboard. Work through these steps for each one.

1. **Look for a command-line tool first.** A CLI is usually the easiest route. Once `gh` is installed and signed in, Claude opens pull requests and reads review comments with no explanation from you. For a CLI that Claude hasn't met before, point it at `--help`, which is enough for it to proceed.

2. **Use MCP when the system has no CLI.** An MCP server connects Claude Code to the external system, and you register it from your shell. This command adds Notion's server over HTTP:

   ```bash
   claude mcp add --transport http notion https://mcp.notion.com/mcp
   ```

3. **Confirm the server is there.** Start a new session in the project where you ran the command, then type `/mcp` to see the server.

4. **Switch off servers you don't need.** Every connected server puts its tool names and instructions into the context. The `/mcp` panel is also where you turn off the ones that the current work doesn't require.

5. **Add code navigation for typed languages.** This step concerns your own code rather than an outside service. If the project uses a typed language, a code intelligence plugin lets Claude go straight to a definition, where it would otherwise read through many files to locate it.